`allowed_hosts`, an environment setting, and `enabled: true`, an agent setting, work as a pair in Claude Managed Agents (beta) when networking is `limited`. The agent setting switches on `web_search` and `web_fetch`, and the environment setting names the sites those tools may reach. A job that reads live data, such as a competitor-pricing report, needs both. With no hosts listed, enabled web tools still return no page or search result. Each listed host also becomes reachable from the sandbox itself. In the TypeScript SDK, the agent half goes in the `tools` array of `client.beta.agents.create`:

```typescript
{
  type: "agent_toolset_20260401",
  default_config: { enabled: true, permission_policy: { type: "auto" } },
  configs: [
    { name: "web_fetch", enabled: true },
    { name: "web_search", enabled: true },
  ],
}
```